A script that hangs on an NVIDIA OpenShell command, with `--timeout` having no effect, is usually holding an inherited pipe open on stdin. Appending `</dev/null` to the command ends the hang; the claude-quickstarts script `openshell/on-work.sh` uses this redirect on its `pgrep` call. One subcommand alone has the behavior of consuming non-terminal stdin completely before sending its request, while the rest ignore stdin. That subcommand is `openshell sandbox exec`.